One resource in a ferry operator's Terraform state has no counterpart anywhere in AWS, and a developer suspects a failed deployment. The directory holds the Amazon S3 setup file for Enterprise Frontier Safeguards (EFS) on Claude Platform, and the resource is working as designed:

```hcl
resource "terraform_data" "first_external_id" {
  depends_on = [aws_s3_bucket.retention]

  input = local.external_id
  lifecycle {
    ignore_changes = [input]
  }
}
```

It creates nothing in AWS. It stores `local.external_id`, a string built from `organization_id` and any `user_profile_id`, and `ignore_changes = [input]` keeps the first apply's value. A check on the bucket policy compares later applies against that value and stops on a mismatch.

Passing new ids with `-var` and adding `"-replace=terraform_data.first_external_id"` overrides the check. That also changes the IAM role names, so once "Test setup" (the Claude Console's check of the bucket) has passed, Anthropic can no longer reach the bucket.